**Giving Claude web access on each cloud**

How Claude can reach the web through server-side tools depends on the platform. Amazon Bedrock supports neither searching nor fetching. Google Cloud Vertex AI cannot fetch, and its search is the basic `web_search_20250305` with no `_20260209` dynamic filtering. Microsoft Foundry has both tools as GA, though Hosted on Azure deployments get just the basic versions, `web_search_20250305` and `web_fetch_20250910`. On the first-party Claude API and Claude Platform on AWS, web search and web fetch are both generally available.